`compaction_summary` (kind `blocks_replaced`) names a preserved-thinking prefix break on the Claude API: older turns were replaced in place by a shorter summary while the tail stayed intact, so the tail's `thinking` blocks follow a history that their `signature` did not record. One fix is to give up the tail's thinking by sending `drop_block` or stripping it. Another is simple compaction, which replays nothing older than the summary. Under the `compact-2026-09-04` beta, on-demand compaction is a third option.